**`mcp-client-2026-09-15`, the middle version**

`mcp-client-2026-09-15` turns on a version of the MCP connector, the beta Messages API feature for calling tools on remote Model Context Protocol (MCP) servers. It supports pinned tool lists, meaning a fixed copy of a server's tools, but it doesn't return images from tools. The older `mcp-client-2025-11-20` provides neither capability. The newer `mcp-client-2026-11-21` provides both pinning and images, apart from images that the API leaves out. Platform support decides which of the three headers is open to a given request.